**So DoorDash counts AI as a win in engineering once more code gets merged, correct?**

No, merged code alone does not meet the bar that DoorDash co-founder and CTO Andy Fang described. Speaking with Boris Cherny in the Office Hours interview series, he said the company ultimately wants customer value to be delivered faster. Proving that means showing customers seeing the product live sooner, not just code getting merged, and Fang called this "the ultimate success metric" for DoorDash. He also noted that the outcome is not purely an engineering matter, since delivery involves design and cross-functional support as well.